**I'm taking Claude Platform 101, but my access is through AWS. The Python samples all use `anthropic.Anthropic()`. Can I still follow along?**

Yes, with three swaps and one caveat. To run those samples on Claude in Amazon Bedrock through the bedrock-mantle endpoint, replace the import, the line that creates the client, and the model ID:

```python
from anthropic import AnthropicBedrockMantle

client = AnthropicBedrockMantle(aws_region="us-east-1")
```

For the model, use an ID that starts with `anthropic.`, such as `model="anthropic.claude-sonnet-5"` for Claude Sonnet 5.

The caveat is that some of the course's samples use features that Claude in Amazon Bedrock does not support. The Claude in Amazon Bedrock docs page lists those features.